A marketing lead narrows a search to one author and a range of dates, then wonders how one set of conditions can work in both her chat app and her mailbox, which search in different ways.

The `search` skill in Anthropic's enterprise-search plugin addresses this by having Claude write a targeted sub-query for each available source, in that source's native search syntax. A sub-query is the version of her question sent to one tool.

For chat, the `from:` filter maps to the sender, `in:` maps to a channel or room, and dates map to time-range filters. For email, `from:` also maps to the sender and dates to time-range filters, while `type:` maps to attachment filters or subject-line searches as appropriate. She writes the filters once, and the skill has Claude translate them separately for chat and for email.